`semrush-api-budget-review` is one of the skills in the Semrush Skills - Automations.app plugin on the Claude marketplace. Its listing says it plans a review of Semrush API quota, entitlement, licensing and read-only queries. The description carries a limit: the skill does this planning "without executing requests", so it does not run the Semrush API calls itself.